**Q: One of our repos was renamed last month. I assume the Claude Tag API still accepts the old name when I add it, correct?**

No. The beta Claude Tag API refuses the request with HTTP 400 and the error code `repository_renamed` when an added entry is a former name of a repository that is available to the organization.

The error does tell you what the repository is called now. Its details object, `BetaRepositoryRenamedErrorDetails`, has a `current_names` field, which is a map of strings. Each key is an outdated entry as you sent it, and the value is that repository's current entry. Reading `current_names` gives you the up-to-date entry for every former name your request added.